# Design note: where MCP credentials live in Claude Managed Agents (Java SDK)

Claude Managed Agents (beta) splits an MCP integration across two objects. An MCP server is an external server that offers tools to an agent. The agent records which server to use, and the session supplies the means of authenticating to it through a vault, an object that holds credentials for MCP server URLs.

**On the agent.** With the Anthropic Java SDK, the declaration consists of a name and a URL and contains no authentication:

```java
var agent = client.beta().agents().create(AgentCreateParams.builder()
    .name("GitHub Assistant")
    .model(BetaManagedAgentsModel.of("claude-opus-5-6"))
    .addMcpServer(BetaManagedAgentsUrlMcpServerParams.builder()
        .name("github")
        .url("https://api.githubcopilot.com/mcp/")
        .build())
    .addTool(BetaManagedAgentsMcpToolsetParams.builder()
        .mcpServerName("github")
        .build())
    .build());
```

Alongside the declaration sits an MCP toolset, which is how the server's tools are given to the agent. The value of `mcpServerName` has to match the server's `name`. Both builder classes come from `com.anthropic.models.beta.agents`.

**On the session.** The session attaches one or more vaults whose credentials correspond to the declared server URLs:

```java
var session = client.beta().sessions().create(SessionCreateParams.builder()
    .agent(BetaManagedAgentsAgentParams.builder()
        .id(agent.id())
        .version(agent.version())
        .build())
    .environmentId(environment.id())
    .asyncTools(BetaManagedAgentsSessionAsyncToolsEnabledParams.builder().build())
    .addVaultId(vault.id())
    .build());
```

`addVaultId` takes the ID of a vault created earlier. The `agent` argument uses the typed `BetaManagedAgentsAgentParams` form, which carries an ID and a version, so the session refers to one specific version of the agent. A session can also take the plain `.agent(agent.id())` form, which names no version.

Because the vault is chosen at session creation, a single stored agent definition can serve several sessions that each attach a different vault.